**Routing the Claude Code GitHub Action through Amazon Bedrock**

Sending inference to Amazon Bedrock instead of the Claude API takes two inputs on the `anthropics/claude-code-action@v1` step in Anthropic's example workflow, one choosing the provider and one choosing the model:

```yaml
use_bedrock: "true"
claude_args: '--model us.anthropic.claude-sonnet-4-6'
```

Before that step, the job needs AWS credentials and a region. An earlier step assumes the IAM role stored in a repository secret and makes your region available to later steps as `AWS_REGION`. That step is `aws-actions/configure-aws-credentials@v4`, and `us-west-2` is an example value to swap for your region:

```yaml
role-to-assume: ${{ secrets.AWS_ROLE_TO_ASSUME }}
aws-region: us-west-2
```